**Q: I'd like to break down Claude Code usage by CLI version and by repo in my dashboards, but I can't find those fields in the telemetry. Are they just not exported?**

Claude Code can export them, but they're opt-in. Three cardinality switches for its OpenTelemetry metrics and events default to `false`: `OTEL_METRICS_INCLUDE_VERSION` adds `app.version`, `OTEL_METRICS_INCLUDE_ENTRYPOINT` adds `app.entrypoint`, and `OTEL_METRICS_INCLUDE_REPOSITORY` adds the `vcs.*` repository identity attributes. The repository switch needs Claude Code v2.1.269 or later. Set the ones you want to `true`:

```bash
export OTEL_METRICS_INCLUDE_VERSION=true
export OTEL_METRICS_INCLUDE_ENTRYPOINT=true
export OTEL_METRICS_INCLUDE_REPOSITORY=true
```

For your case, the version and repository variables are the two you need.